**Test plan: event sequences a run tracker must survive**

These fixtures exercise a client that follows dynamic workflow runs (agent-started jobs spread over threads) in Claude Managed Agents, beta. Replay each sequence and check the tracker's state.

| Case | Setup | Events for the run | Expected state |
|---|---|---|---|
| Repeat pause | Budget reached, raised, reached again | `status_running`, `status_idle`, `status_running`, `status_idle` | Paused, still open |
| Born paused | An in-flight model request starts a run during a budget pause | `status_idle` possibly first | Paused; no missing-event error |
| Ends in the pause | Run stays paused | `status_idle`, `status_ended` | Ended, pause cleared |
| Redundant interrupt | `user.interrupt` during the budget pause | Nothing new | Unchanged |
| Quiet resume | Budget removed; run has no thread at work | `status_running` | Running |

Event names carry the `workflow_run.` prefix.

**Notes on the cases**

For "ends in the pause", no `status_running` sits between the two events, so a tracker that clears its paused flag only on `status_running` fails. Give one fixture a `timeout_error`: a pause might not halt the run's lifetime, which makes this a real outcome.

For "redundant interrupt", assert that the tracker doesn't wait for another `workflow_run.status_idle` and doesn't mark the run ended. The interrupt ends nothing.

For "quiet resume", write two session variants. In one the session returns to `running`; in the other a call is waiting on the client, so it doesn't.

Add a session-level case too. The session reports `budget_reached`, yet nothing paused at the budget still waits: no run, no thread, no unread ending notice (one held by your interrupt is excluded). Raising the budget then starts no work, and the tracker should accept a new `session.status_idle` that lacks `budget_reached`.